"I left feedback on slide four," a coworker tells Anselm, a sales engineer who uses a screen reader. He tabs through the Claude Slides deck and finds no trace of it on the slide.

The feedback is attached to a marker that isn't present yet. Every comment on a Claude Slides deck or a Claude Design design has a marker on the artifact, but markers exist only while comment mode is on. Anselm moves to the "Comment" button in the artifact panel's header and presses Return or Space (Enter or Space on Windows) to turn that mode on. He can then press Tab until he reaches a marker. Each marker is named with the comment's author, which tells him when he has landed on his coworker's note.